**Who added this server?**

Nadia, office manager at a Claude Enterprise law-tech startup, wants to ask whoever set up each connected server whether the team still uses it.

The `created_by` field on connectors from `GET /v1/organizations/connectors` (beta Connectors API, Claude Enterprise only, header `anthropic-beta: ce-connectors-2026-09-16`) tells her. A `user_actor` is a member; its `name` and `email_address` are null once that person has left the organization or deleted their account. An `api_actor` is an Admin API key, identified by an `api_key_id` prefixed `apikey_`. A `system_actor` is an automated Anthropic process.

Sometimes `created_by` is null because the creator is unknown. That happens for a connector at the URL of one of Anthropic's default connectors that was added before 2026-07-01 UTC, when either Anthropic or a member may have added it, and, rarely, for one added by an account that no longer exists.